Getting, adding, updating, deleting, moving and reverting blocks each has its own tool in one Claude Marketplace plugin: `blocks_get`, `blocks_add`, `blocks_update`, `blocks_delete`, `blocks_move` and `blocks_revert`. A seventh tool, `markdown_add`, sits beside them in the tool list and is the only one named for Markdown. All seven belong to Craft, the plugin for creating structured documents, managing tasks and building a personal knowledge base from Claude.